**One afternoon, one change, zero quality risk. Which Claude API optimization gets the slot?**

Prompt caching. Anthropic's guide "Optimizing for cost and intelligence" uses the term "free wins" for levers that cut spend without touching quality, and it names prompt caching, which caches repeated context, as the largest of them. The other free wins are token hygiene, a prompt audit against the model you run, and batch processing at 50% off for work that can wait up to 24 hours. As one measured example, a 20-issue triage job on Claude Sonnet 5 cost $3.36 a run with caching off and $0.57 a run with caching on. The guide recommends turning caching on for any workload and any model.